**Claude Sonnet 5 turned off on the Enterprise plan: effect on Claude Tag**

Claude Sonnet 5 powers the permission checker that reviews actions in Claude Tag channel sessions and routines, which run in auto mode. On the Enterprise plan, an admin can turn a model off for the whole organization. While Claude Sonnet 5 is off, the checker blocks actions it would otherwise allow, such as calls to an external API from a channel thread or a routine run. Actions that an auto mode allow rule names are the exception and still run.